Grace got a data analysis bot answering her newsroom's Slack questions from a notebook on her laptop. The last cell never finishes, and she would like the bot to run somewhere other than her own machine.

The unfinished cell is expected. The Claude Cookbook's Slack data analyst bot, which wraps a Claude Managed Agents agent in Bolt for Python, starts with a call that connects to Slack, listens and blocks for as long as the bot runs:

```python
from slack_bolt.adapter.socket_mode import SocketModeHandler

SocketModeHandler(app, os.environ["SLACK_APP_TOKEN"]).start()
```

In the notebook, the ■ interrupt button stops it. `app` is the Bolt app, and `SLACK_APP_TOKEN` is the app-level token (`xapp-...`) with the `connections:write` scope. Socket Mode means that Slack delivers events over a WebSocket, so no public URL is needed. To deploy, Grace copies the code into a `.py` file and runs it anywhere that can hold a long-lived WebSocket connection.